**Q: I passed `target_audience` and `key_features` in `context` to the Claude Cookbook's `FlexibleOrchestrator`. Claude automatically gets those, doesn't it?**

Not with the example prompts as written. The Python class unpacks the dictionary's keys as template variables for both the orchestrator (planning) prompt and the worker (subtask) prompts:

```python
orchestrator_input = self._format_prompt(self.orchestrator_prompt, task=task, **context)
```

A variable only lands in the prompt text where the template has a matching placeholder. The example's `ORCHESTRATOR_PROMPT` uses just `{task}`, and `WORKER_PROMPT` uses `{original_task}`, `{task_type}` and `{task_description}`. Neither contains `{target_audience}` or `{key_features}`, so those values never reach the model. To send them, add lines such as `Audience: {target_audience}` and `Features: {key_features}` to the templates. After that, omitting either key from `context` raises a `ValueError` for the missing prompt variable.